A contracts manager had a half hour free on Thursday and wanted to know what to prepare before setting up her team's new contract review tool, and whether the slot was long enough.

On first use, the Commercial Counsel plugin from Anthropic's claude-for-legal repository runs a cold-start interview, a conversation of about ten minutes meant to learn how the team actually works. It asks about playbook positions, escalation rules and "the thing that makes you groan when it hits your desk." It then asks for 5-10 recent signed agreements so that it can see the team's positions in real deals. More is better, and 20 gives a clearer pattern.

She should gather those signed agreements beforehand and then run:

```
/commercial-legal:cold-start-interview
```

The same command re-runs the interview later if she wants to go through it again.